Tomasz, a developer adapting Anthropic's Claude for Financial Advisors plugin for his firm, wants to change which fields come back when Claude looks up a client's alternative investments. He opens `providers/cais/ask-caisey.md` and wonders whether it is the right place. It is not. The "Asking CAISey" rules govern reads that question CAISey, the assistant of CAIS, through the `ask_caisey` tool, and they cover three things: how to word each question, which thread it goes in, and what to do with the answers only CAISey gives. Everything else follows the read's own instructions, including the fields it fills, the status it returns and how it quotes what CAISey does not hold. The fields Tomasz wants to change belong to those instructions.